**Allowing Code sessions in WSL on a managed Windows device**

A managed device running Claude Desktop on 3P (third-party deployments) refuses Code sessions in WSL by default. Windows endpoint policy does not extend into WSL. Once any managed configuration is present, the single way to permit these sessions is a value of `false` set machine-wide under `HKLM`. It has to come from an MDM profile, because bootstrap servers, the Admin Console and the local configuration file are not valid routes. The boolean to set, added in 1.19367.0 as "Block WSL sessions", is `disableWslSessions`.